A developer whose shell exports `ANTHROPIC_API_KEY` may still want one `ant` CLI command to run under a particular profile, a named configuration file. Setting `ANTHROPIC_PROFILE` would not achieve that under the Anthropic SDK's credential order, where `ANTHROPIC_API_KEY` and `ANTHROPIC_AUTH_TOKEN` come first. The latest version of `ant` offers a route outside that order, in which API requests disregard those two variables and `ANTHROPIC_BASE_URL` as well. That behavior applies when the profile is passed on the command line with the `--profile` flag.